**Q: Thinking of running our coding agent on Claude Opus 5.5 at `xhigh` all the time. How much extra accuracy does that buy?**

Little, relative to the price, in Anthropic's measurements on its SWE-bench Pro subset. The effort parameter sets how much the model thinks, calls tools, and self-verifies. Results for Claude Opus 5.5:

| Effort | Tasks solved | Cost per task |
| --- | --- | --- |
| `low` | 87.4% | $0.11 USD |
| `medium` (default) | 92.8% | $0.21 USD |
| `high` | 95.3% | $0.29 USD |
| `xhigh` | 96.7% (a single run) | $0.74 USD |

Going from `high` to `xhigh` added 1.4 points for more than double the cost. Costs here are per task, not per solved task, and the subset's scores aren't comparable to the public leaderboard.